Rows that sum to the total and a refresh timestamp later than the month's last day both look like proof that a month is closed, and neither is. Figures for a past month may still move, since data freshness rules let usage and cost be revised afterward and no set date ends that. This applies to Claude Platform's Usage and Cost Analytics API, in beta under `analytics-usage-cost-2026-08-24`, where the timestamp is `data_refreshed_at` (`DataRefreshedAt` in C# and Go, `dataRefreshedAt` in Java and PHP).